**Q: Tidying up after MCP tunnel setup in Claude Enterprise. My plan: delete the token Secret, strip the matching Helm value, done. Anything wrong?**

Two things. Deleting the Secret first is correct, since a running install doesn't need its setup token:

```bash
kubectl -n mcp-tunnel delete secret tunnel-setup
```

Use your install's name in place of `mcp-tunnel` if it differs.

The first problem is the value. Leave `certificates.setupTokenSecret` in place, because later upgrades and syncs work without the Secret. The second is that deleting the Secret doesn't revoke the token. An Owner still has to revoke it under **Setup tokens** on the tunnel's page, and until it's revoked or expires, its holder can add or revoke a certificate authority on the tunnel. Docker Compose installs skip the Secret and this command.